**I'm on `ant` CLI 1.34.0 and skill paths work. Can I list a subagent by path too?**

Upgrade first. A path under `multiagent.subagents.predefined_agents` or `multiagent.workflows.predefined_agents` needs CLI version 1.40.0 or later, even though `ant apply` itself starts at 1.30.0. On a new enough CLI, a lead Claude API agent names its subagent with the relative path to that agent's file. Here `agents/lead.md` points at `agents/reviewer.md`:

```markdown
---
name: Engineering lead
model: claude-opus-5-6
multiagent:
  type: multiagent_20261001
  subagents:
    type: enabled
    predefined_agents:
      - ./reviewer.md
---

You coordinate engineering work. Delegate code review to the reviewer.
```

`ant apply` creates the two agents in dependency order and fills in the reviewer's real ID.